**Member tools in `computer_toolset_20260801`**

`computer_toolset_20260801` is the computer use toolset on the Claude API, and each desktop action in it is a member tool. Claude calls one with a `tool_use` block in which `name` is the member and `toolset_name` is `"computer"`. The `input` object contains only that member's parameters and has no `action` field. A shift+click appears as:

```json
{
  "type": "tool_use",
  "id": "toolu_01Qg8m3XqC5aRy7tD2eS4jUg",
  "name": "left_click",
  "toolset_name": "computer",
  "input": { "coordinate": [500, 300], "text": "shift" }
}
```